**Rolling back a failing Claude apps gateway deployment on ECS Fargate**

When the tasks of a deployment keep failing, the worked AWS example for Claude apps gateway (the gateway that Claude Code developers sign in to) has ECS roll that deployment back. The mechanism is the deployment circuit breaker, enabled through `deploymentCircuitBreaker={enable=true,rollback=true}`. The same `aws ecs create-service` call runs one Fargate task in `$PRIVATE_SUBNETS` with `assignPublicIp=DISABLED`, applies the gateway security group `$GW_SG`, attaches the target group `$TG_ARN`, and allows 60 seconds of health check grace:

```bash
aws ecs create-service --cluster claude-gateway --service-name claude-gateway \
  --task-definition claude-gateway --desired-count 1 --launch-type FARGATE \
  --deployment-configuration "deploymentCircuitBreaker={enable=true,rollback=true}" \
  --health-check-grace-period-seconds 60 \
  --network-configuration "awsvpcConfiguration={subnets=[$(echo $PRIVATE_SUBNETS | tr ' ' ',')],securityGroups=[$GW_SG],assignPublicIp=DISABLED}" \
  --load-balancers "targetGroupArn=$TG_ARN,containerName=gateway,containerPort=8080"
```